Dropped-thinking entries still appear in the final test run of a screenplay feedback service, and the developer assumes the fix failed. Some of the test conversations move between Claude Sonnet 5.5 and Claude Opus 5.5 partway through, and the tally script adds every entry together.

Preserved thinking on the Claude API involves two checks. One recomputes the conversation behind a thinking block and reports an edit as `prefix_binding_mismatch`. A separate model check decides whether the current model can read the block at all, which is where switching models mid-conversation comes in.

In a run with `drop_block`, which drops such blocks instead of failing the request, model-check entries are counted separately. Arm 3 of the three-arm protocol (the fixed harness, `drop_block` set in the eval runner's configuration) targets no `prefix_binding_mismatch` entries. The developer splits the recorded `input_transformations` into two tallies and applies the zero target to prefix mismatches alone.